`https://platform.claude.com/workspaces/{workspace}/agents/sessions/{session.id}` is the address pattern of the Anthropic Console's session UI for Claude Managed Agents. Opening it shows a session's tool calls and messages as they stream in, which spares a developer from parsing the event stream by hand. Print it straight after creation when iterating locally. `{workspace}` is `default` only for an API key in the organization's Default workspace; otherwise it is the workspace's ID.

```ts
const session = await client.beta.sessions.create({
  agent: agent.id,
  environment_id: environmentId,
});
console.log(`https://platform.claude.com/workspaces/${workspace}/agents/sessions/${session.id}`);
```